An Admin API key used with Claude Platform's Usage and Cost Analytics API (beta) should belong to the data-collecting service alone. Keep it in a secrets manager and rotate it regularly. For a Console Admin API key, setting a key expiration at creation enforces that rotation. A Console organization can use a Workload Identity Federation rule with the `org:admin` scope instead, so the service gets short-lived tokens and no long-lived key exists to leak.